A stack update for Enterprise Frontier Safeguards (EFS) S3 storage means rerunning the `aws cloudformation deploy` command with its `--parameter-overrides` part. Any parameter omitted from that part holds on to its old value, even when the template file shows another. The scope for change is narrow: after deployment, the bucket configuration, bucket policy, key policy, roles and role policies must not be edited, except to set `ReviewExpiryDays`, the lifetime of review files. A bucket missing a required lifecycle rule, or carrying an extra expiry rule, fails "Test setup" or a later check.